A small dot has appeared on the **Settings** menu of the Claude for Government tenant admin portal. Devon, who took over as tenant administrator from a colleague last month, wonders whether it is a cosmetic badge he can ignore.

The notification dot means that a required step is unfinished, and the place to see which one is the Readiness page. Devon opens it at **Settings > Readiness** in the tenant admin portal. The page shows what is blocking the tenant's organizations from using Claude and where each item is resolved.

The normal rhythm is simple. A tenant administrator works through Readiness once during initial setup, as Devon's predecessor did, and then returns whenever the **Settings** menu shows the dot. For Devon, today's dot is that signal to come back.